**What is Merchkit, and what does connecting it to Claude get me?**

Merchkit is listed in the Claude marketplace as a plugin. Its listing describes it as an AI-Native product catalog built for agentic commerce, and files it under PIM, PXM, Product Feed and Agentic Commerce Optimization. According to Merchkit, once you connect the plugin to Claude you can work on your live catalog in conversation. The listing puts the benefit as "no exports, no spreadsheets, no switching tabs," meaning you ask Claude about the catalog directly without first pulling the data out into another file or moving between browser tabs.